Rosa coordinates volunteers for a food bank and wants Claude to update shifts in her scheduling app. She is about to paste her username and password into the chat so that Claude can get in.

A custom connector fits better. It links Claude to the app's remote MCP (Model Context Protocol) server, and adding one typically involves an OAuth authentication process. In that process, Rosa signs in to the application and grants specific permissions. Claude can then interact with the app on her behalf without ever seeing her actual password. OAuth is typical but not universal, since some connectors use an API key or another fixed credential instead of it or in addition to it. Rosa can revoke the permissions at any time by disconnecting the connector in Claude's settings or in the third-party service's security settings.